**Q: Someone cited "SEP-1850" in a chat. How do I pull it up without scrolling through a list?**

Use the number in the URL path. On the Model Context Protocol (MCP) docs site, every Specification Enhancement Proposal (SEP, the document type used to propose major MCP changes) can be reached at this path:

```
/seps/<number>
```

For the proposal you were given, that becomes:

```
/seps/1850
```

Drop the "SEP-" prefix and put only the digits after `/seps/`. You do not need the proposal's title. SEP-1850, for what it's worth, is "PR-Based SEP Workflow", a Process proposal with status Final that was created on 2025-11-20.